**Q: Where can I check how much API credit my Claude plan gave me and when it expires?**

Look in the Claude Console, on the **Billing** page at platform.claude.com/spending/billing. All credits appear there with their amount and expiry date, and that includes the monthly API credits that come with Max, Ultra, and Team plans. Those monthly credits go to the Console organization linked to your plan, so that is the organization to view. The expiry date is worth watching, because unused monthly credits expire at the end of each billing cycle.